**Decision guide: the Patlytics connector or the Patlytics web app?**

Patlytics offers patent search inside the assistant through a connector listed in the Claude marketplace, and it also has a web app. The kind of task determines which one to use.

*First, check access.* The connector is for existing Patlytics users. Sign-in is individual: every member uses their own account via OAuth, and what comes back is scoped to their organization.

*If the task is finding or reading something, use the connector.* Its five tools are `find_similar_patents`, `get_patent`, `list_portfolios`, `list_vault_patents` and `search_npl`, and each one is read-only. Between them they cover searching, lookup and listing.

*If the task is seeing which patents are already saved, use the connector as well.* It can list the organization's Workspace patents, and it can also list the user's Patent Vault.

*If the task is deeper patent work, use the web app.* These run there:

- freedom-to-operate opinions
- infringement and invalidity claim charts
- patent drafting

*If a search turns into deeper work partway through, follow the link.* The Patlytics web app is linked from every connector result, so a user who finds a patent in the assistant and then needs a claim chart can continue from that result.